**Environment expiry in Claude Code cloud sessions**

The environment of a Claude Code cloud session can expire, and work that hasn't been pushed, along with files in the session, can be lost when it does. Claude Code gives advance notice with one of two warnings:

```text
Work in this session that isn’t pushed can be lost soon
Files in this session can be lost soon
```

The first warning concerns unpushed work, and the second concerns the session's files.